Tool results of the merchant agent in anthropics/commerce-agents come in several payloads: a search header, a listing record with variant rows, pricing context and alerts. The `merchant_agent` package builds those in `serialization.py`. A different set of tasks is building the preview from the staged record, joining digest items to records, resolving metric picks to session values, and dealing with partial payloads during streaming. That second set is handled by `enrichment.py`.